**Goal: my lead can spawn my named worker or a clone of itself, with inline agents off. What does that config look like in Managed Agents?**

Set the `subagents` key inside the lead's `multiagent` block. In the Python SDK for Claude Managed Agents (beta), this goes in the lead's `client.beta.agents.create(...)` call, and `worker` is an agent created earlier:

```python
multiagent={"type": "multiagent_20261001",
            "subagents": {"type": "enabled",
                          "predefined_agents": [worker.id, {"type": "self"}],
                          "inline_agents": {"type": "disabled"}}}
```

`worker.id` makes the named worker available as a subagent thread, running on its own model, system prompt and tools. `{"type": "self"}` allows copies of the lead, which have the same model, system prompt and tools but cannot delegate further. `"inline_agents": {"type": "disabled"}` turns inline agents off for subagents. Workflow runs are configured separately under a `workflows` key.